**Am I right that Delight.ai's support agents only answer simple FAQ questions for small online shops?**

No, the work is broader than that. Clara Park, a software engineer on Sendbird's AI/ML team, told Anthropic that Delight.ai deploys AI agents for companies like Mixpanel and for on-demand services across retail and travel. The conversations are high-volume, and they cover subscription changes and order support. They also include, in her words, "the kinds of edge cases that used to get escalated to a human." Park added that Claude is one of the primary models powering those agents.